Someone searching the current Opus, Sonnet or Haiku lineup for a 5.1 or 5.2 release will find none, and an ID invented on that pattern would cause a Claude API error. Those two versions belong to other families, where they come with 1M tokens of context and 128K tokens of output. In the Fable family the aliases are `claude-fable-5-1` and `claude-fable-5-2`. In the Mythos family, open to verified organizations only, they are `claude-mythos-5-1` and `claude-mythos-5-2`.